`expires_in` accompanies the `access_token` returned when a Workload Identity Federation (WIF) exchange succeeds, and it states how long that token lasts, counted in seconds. In a GitHub Actions setup, the exchange turns GitHub's signed identity token into a short-lived Anthropic credential that the CI job uses to call the Claude API. The `access_token` value itself begins with `sk-ant-oat01-`.